A language learning app ranks quiz answers by token probabilities and fixes a seed for its test runs. The developer points the same OpenAI SDK code at Claude. Nothing errors, but `logprobs` in the response is empty.

The OpenAI SDK compatibility layer, which lets OpenAI client code test the Claude API, accepts a number of OpenAI request fields and ignores them:

- Probabilities and sampling: `logprobs`, `top_logprobs`, `logit_bias`, `presence_penalty`, `frequency_penalty`, `seed`
- Bookkeeping: `metadata`, `store`, `user`, `service_tier`
- Output and reasoning: `audio`, `modalities`, `prediction`, `reasoning_effort`

A successful call is therefore no sign that these settings applied. The response's `logprobs` field is always empty in the layer, so the app's ranking has no data to use, and its seed has no effect. The developer should set aside logic that depends on these fields when comparing models.